Four months into a kitchen remodel, one homeowner's chat with a renovation planner holds three separate summaries in its stored history. The developer wonders whether to merge them so that the model sees everything.

Several summaries are normal under threshold compaction, the beta Messages API feature (header `compact-2026-01-12`, edit type `compact_20260112`) that condenses older context when input tokens reach a trigger, 150,000 by default. A long-running conversation can be compacted more than once, and each time the response begins with a `compaction` block.

The last of these blocks reflects the final state of the prompt. Its summary replaces the content before it, including the two earlier summaries. To see what the model currently has about the cabinet order, the developer reads the third summary and the messages after it. One exception applies: the API ignores a block whose `content` is `null`.